# Three levels of platform support for Claude's thinking budget

A thinking budget is the token target that a developer gives Claude by setting `thinking` to `{"type": "enabled"}` with `budget_tokens`. The feature is called extended thinking. It is a legacy setting for earlier models, and Claude 4.7 and later models reject it with a 400 error. On every platform that offers it, the Messages API is the only API that accepts a budget. The platforms differ in which models they pair with the feature, and they fall into three levels.

**Widest: the Claude API.** Five models are covered. The status is available for Claude Mythos Preview, Claude Opus 4.5 and Claude Haiku 4.5, and deprecated for Claude Opus 4.6 and Claude Sonnet 4.6.

**Middle: four models.** This level has Claude Opus 4.5 and Claude Haiku 4.5 as available, and Claude Opus 4.6 and Claude Sonnet 4.6 as deprecated. It contains Amazon Bedrock (bedrock-runtime), Claude Platform on AWS, Microsoft Foundry hosted on Anthropic, and Claude Models on Google Cloud. The Google Cloud offering comes in an Anthropic managed form and a Google managed form, and the two have identical support.

**Narrowest: one model.** Amazon Bedrock (the offering separate from bedrock-runtime) and Microsoft Foundry hosted on Azure list Claude Haiku 4.5 alone. A Foundry user who needs a budget on Claude Opus 4.5 finds it under the hosted-on-Anthropic option.

Support therefore belongs to a pair, one model on one platform. Knowing that a model takes `budget_tokens` on the Claude API does not settle whether it does so elsewhere, and a request moved from a wider level to a narrower one may name a model that the new platform does not list for the feature.